# Authorization server connections in Claude Tag

Claude Tag's federated agent access lets Claude call your organization's APIs without keeping a permanent secret for them. One form of it, the authorization server connection, relies on an exchange of two tokens with an OAuth 2.0 authorization server that your organization operates.

The first token is the **identity token**. Claude presents it to your authorization server as a statement of who is asking. It names two parties: your organization, and the agent behind the request. An agent, in Claude Tag, is Claude's identity in one Slack channel, so the token tells your server which channel's Claude wants access. The identity token is based on the Workload Authorization Grant draft specification.

The second token is the **access token**, and it is one of yours. Presenting an identity token doesn't entitle Claude to anything by itself, because your server decides whether to issue an access token for it. When the server agrees, Claude receives the access token and uses it to call your APIs.

Neither token is kept for long. An identity token expires 10 minutes after it is issued, and your server should check its `exp` claim, allowing up to 60 seconds of clock skew. The access token that comes back is held by Agent Proxy only until that token expires. As a result, Claude stores no long-lived credential for your systems.

The sequence for a single exchange is:

1. Claude sends a short-lived identity token to your authorization server.
2. Your server verifies the token and decides whether this organization and agent get access.
3. Your server returns one of its access tokens.
4. Claude calls your API with the access token, which Agent Proxy retains until its expiry.